**I was planning to have Claude dive into feature work from the very first context window of a multi-window build. Anything I should do differently?**

Reserve that first window for scaffolding, and give it a prompt of its own. In it, Claude sets up a framework: it writes tests and creates setup scripts. The context windows that follow use a different prompt and iterate on a todo-list.

Among the setup scripts, encourage something like `init.sh`, which gracefully starts servers and runs the test suites and linters. Every later session that begins from a fresh context window can call that script, which prevents Claude from repeating the same setup work each time it continues the task.